A call-center outsourcer's developer wants a terminal printout of every company-owned Claude add-on, latest first. He has sketched a `while` loop to track page tokens by hand.

The Python SDK makes that loop unnecessary for the Plugins API. This lists the plugins in the organization's own marketplaces, newest first:

```python
client = anthropic.Anthropic()

plugins = client.organization.plugins.list(owner_type="organization", limit=20)

for plugin in plugins:
    print(f"{plugin.id}: {plugin.name}")
```

The `for` loop fetches more pages as needed. `limit=20` is therefore the page size, and the printout does not stop at 20 plugins.

The example reads an Enterprise Admin API key from the `ANTHROPIC_API_KEY` environment variable, and the `read:plugins` scope covers the call. The API is for Claude Enterprise organizations only, not Claude Console organizations or those with HIPAA readiness enabled.